A clean launch into fullscreen rendering wipes out the record of earlier startup crashes, and each Claude Code version keeps a separate tally. Why the session was fullscreen also matters. A crash goes on the record only if the research preview renderer was chosen by Claude Code's default, by an accepted startup dialog, or by the saved `tui` setting. These rules define how Claude Code counts failed starts, the number behind its fallback to the classic renderer.